"Helping agents see and understand data." That sentence is the tagline of a connector in the Claude marketplace, and it is the developer's own statement of what the product is for. The developer is Tableau, and the plugin carries the company's name, Tableau. Its marketplace listing shows the tagline twice, once under the plugin's title and again above the list of tools.